Image results are part of web search in Claude chats. When web search is enabled on a supported model, such as Opus 5.5, Sonnet 5 or Haiku 5.5, Claude can search for images and display them directly in the conversation. It selects them from web search results and places them alongside its text response. No separate setting exists to turn on, since enabling web search covers images as well.